**Claude Desktop 19.56994.0 and policy helpers**

Claude Desktop 19.56994.0 or later is the version to update to when a `policyHelper` returns every limit from the organization's Claude Desktop policy and the policy message still appears. A policy helper supplies Claude Code's managed settings through its output. Versions before 19.56994.0 report a replaced policy whenever a helper supplies those settings. That applies to sessions on the device, and also to sessions over SSH and in WSL.